**Create Workspace with a customer-owned bucket attached returned an error. How do I know that no workspace was made?**

Check the error code. For Enterprise Frontier Safeguards (EFS, in beta), an Admin API Create Workspace request that includes your Amazon S3 bucket creates nothing when it returns any of these:

* `approval_required`
* `baa_confirmation_required`
* `human_review_on_with_external_storage`
* `transcripts_storage_required`
* `authorization_check_unavailable`
* `grant_required`

The first four mean the same as they do when you attach a bucket to an existing workspace. `authorization_check_unavailable` calls for a delayed retry: read the `Retry-After` header, wait that number of seconds, and send the request again.